Kwame is a platform engineer at a retail chain with dozens of teams on Claude Enterprise. He has two chores: pulling Claude usage and cost numbers into the company's own internal reports, and adjusting spending caps for every team at the start of the fiscal year. Doing either by hand, one team at a time, would take him days.

Two APIs, meaning interfaces that his programs can call, handle these jobs. The Analytics API provides the same data as the Claude Enterprise analytics features, such as usage and cost by group and user, so Kwame's reporting job can fetch it directly. The Admin API lets admins script spend limits across many groups, so he can write one script that sets the limits for all of his teams. The Analytics API supplies his numbers, and the Admin API applies his limits.